**Should one unreadable session stop the whole export?**

*Question:* I'm writing our runbook for Compliance API exports. What should the job do when a local session's transcript is too large even in chronological order? Abort and discard what it has?

*Answer:* Neither abort nor discard. If an oldest-first request to the Claude Compliance API's `GET /v1/compliance/apps/sessions/local/{session_id}/messages` returns a 400 with `error.details.error_code` set to `transcript_page_read_limit_exceeded`, do not retry it. The runbook steps are:

1. Keep the pages already read for that session.
2. Record the session as incomplete.
3. Continue with the rest of the export.
4. Contact your Anthropic representative and include the value of the `request-id` response header.

The job needs to capture that header from the failed response so it is available for the last step.